Dana's Model Context Protocol (MCP) server asks the connected client to have an LLM write release notes from a list of commits. She worries that a generation could ramble on without end, and she has considered trimming long replies in her own code afterwards.

MCP's `sampling/createMessage` request has a parameter for this: `maxTokens`. It is required, it is a number, and it gives the requested maximum number of tokens to sample, in order to prevent runaway completions.

```json
{
  "messages": [
    { "role": "user", "content": { "type": "text", "text": "Write release notes for these commits: ..." } }
  ],
  "maxTokens": 1000
}
```

The value is a ceiling and not a target. The client MAY choose to sample fewer tokens than the requested maximum, so Dana cannot count on all 1000 being available. Sampling is deprecated as of protocol version 2026-07-28 (SEP-2577), staying specified for at least twelve months.